The GitLab maintainer at a nonprofit has handed Omar, the operations director, a token beginning with `glpat-` and said, "Put this wherever Claude needs it." Omar is an Owner in the Claude organization but has never done this.

The token goes into Claude Tag as a GitLab connector, which takes the Owner role or the Claude Tag Admin permission:

1. Go to **Organization settings > Claude Tag** (https://claude.ai/admin-settings/claude-tag).
2. Under **Claude's access**, select the **Claude's connectors** tab and click **Add**.
3. Search for **GitLab** and select it.
4. Paste the token into **Claude's personal access token** and click **Connect**.

If this is GitLab's first token, it is on in every workspace and channel as soon as Omar saves it. A later token starts off everywhere until its places are picked under **Assign access** on GitLab's page.